Lena wrote a tutoring chatbot on the Claude API months ago. Her two little functions for adding messages to the history each take a string and nothing else. She now wants to add a calculator tool and a date tool, and plans to drop a loop on top of the existing code.

The helpers need updating first. Once tools are involved, messages carry multiple blocks, such as text blocks, tool use blocks in which Claude requests a tool, and tool result blocks carrying the output back. Functions that assume plain text can't handle those properly. Before building the tool-use loop, Lena should rewrite her user and assistant message helpers so each accepts any of three inputs: a string, a list of blocks, or a complete message object. Then the loop can pass in Claude's whole response or a batch of tool results without special handling.